Compiling and starting the Zoom Meeting SDK for Linux demo means moving through three directories, according to the Linux guide in the Zoom plugin for Claude. In `demo` you run `cmake -B build`. In `build` you run `make`. The program is not started from `build`; you change to `bin` and run the demo there under the name `meetingSDKDemo`:

```bash
cd ../bin
./meetingSDKDemo
```